A senior analyst has three different per-share values for one stock and must publish a single number. Step 5 (Valuation Reconciliation) of Task 3 in the initiating-coverage skill, from anthropics/financial-services, combines them in a valuation summary table.

Discounted cash flow (DCF), trading comps on a next-twelve-months (NTM) basis and precedent transactions each get low, base and high values plus a weight. The weighted base values are summed and rounded into a price target. With the workflow's made-up figures:

```
Method                  Low     Base    High    Weight  Weighted Value
DCF Analysis            $42     $46     $51     50%     $23.00
Trading Comps (NTM)     $64     $71     $78     40%     $28.40
Precedent Trans.        $70     $79     $88     10%     $7.90
```

The sum is $59.30, rounded to $59.00. Upside is the price target divided by the current price, minus 1, so $59.00 / $42.00 - 1 gives the 40% shown in the table.